**Gusto, QuickBooks Payroll or neither: where the plan-payroll chain ends**

The plan-payroll skill in Anthropic's Small Business plugin builds on a ledger (MYOB, NetSuite, QuickBooks, Xero or Zoho Books) and draws extra detail from Gmail or M365, PayPal, Square, Stripe, and either Gusto or QuickBooks Payroll, with CSV and timesheet uploads as the fallback. The payroll system determines how its third step finishes.

That step starts the same way in every setup. The payroll-prep skill receives the pay period, the roster and the cash verdict from the chain's opening forecast. It returns a run sheet that goes person by person, each anomaly flagged against the person concerned, totals, and the cash needed on the pay date. To judge whether the run clears, it reuses the existing forecast plus anything the invoice reminders are expected to collect, without recomputing.

| Situation | Outcome |
|---|---|
| Gusto connected | The run is staged in Gusto. payroll-prep writes the approved inputs with `update_payroll` and never calls `run_payroll`. The owner submits. |
| Gusto reports blockers | A validated run sheet for manual entry, which inherits payroll-prep's blocker list. |
| QuickBooks Payroll connected | A validated run sheet that the owner keys in, because the connector holds reads and no run-staging write. |
| Neither connected | A validated run sheet for manual entry. |
| A connected system reports employees but delivers none | payroll-prep stops the staging path, and the chain ends on the run sheet and says so plainly. |

Staging depends on the connected system actually returning both a roster and a schedule. The skill regards the run sheet as a complete outcome and not a degraded one, and it describes the QuickBooks Payroll route as "what the connector holds today, not a lesser path."